**Discovery stage (Agent Skills)**

Discovery is the first of the three stages of progressive disclosure, the process by which AI agents load Agent Skills. It takes place at startup. During discovery the agent loads only the name and description of each available skill, which is just enough to know when that skill might be relevant. The full `SKILL.md` instructions are not loaded at this point.